**I'm estimating costs before we try async tools in Claude Managed Agents. Where would extra tokens come from?**

There are two places to look. First, with async tools (beta) the server supplies the agent with a pair of tools: one starts scripts, the short programs from which the agent makes its tool calls, and the other waits. The definitions of both count toward input tokens on every model request.

Second, script output can lead to more requests. Whenever a script produces output, the agent can read it in a new model request, and that request includes the two definitions again. To limit the cost, set a session budget in the request that creates the session, because you can't add one later.